Bedtime stories in a children's reading app have always run about the same length, and the output limit was tuned on Claude Sonnet 4.6 to fit them closely. Since the move to Claude Sonnet 5, some tales end before the dragon gets home, though they contain no more words than before.

One cause to check is tokenization, the way text is split into tokens. Claude Sonnet 5 uses a new tokenizer that produces approximately 30 percent more tokens for the same text, so a `max_tokens` limit tuned for Claude Sonnet 4.6 might truncate equivalent output.

The exact increase depends on content and workload shape, so the developer should check token counts on real stories and raise `max_tokens` in the Claude API request to match. That limit also covers thinking, which Claude Sonnet 5 runs by default.